**Optional binary servers for the Bio-Research plugin**

Anthropic's Bio-Research plugin lists two optional MCP servers that require a separate binary download, available from their GitHub releases. 10X Genomics txg-mcp, under the category placeholder `~~genomics platform`, provides cloud analysis data and workflows; its releases are at https://github.com/10XGenomics/txg-mcp/releases. ToolUniverse, under `~~tool database`, offers AI tools for scientific discovery from Harvard MIMS, with releases at https://github.com/mims-harvard/ToolUniverse/releases.